**Giving a Claude Code worktree its own tmux session**

A Claude Code session that runs in an isolated git worktree can have a tmux session created for that worktree at launch. Two flags are needed together: `--worktree` (or `-w`) for the worktree and `--tmux` for the session, as in `claude -w feature-auth --tmux`. The second depends on the first. If you prefer traditional tmux over the iTerm2 native panes that Claude Code picks when they are available, change the flag to `--tmux=classic`.